**Q: First time using a thinking budget. Which model should my test request name?**

*I'm calling Anthropic's Claude API directly with the Python SDK and want to try `budget_tokens`.*

Three models have extended thinking (a token budget for reasoning, set per request) marked available on the Claude API's Messages API: Claude Haiku 4.5, Claude Opus 4.5 and Claude Mythos Preview. With Claude Haiku 4.5:

```python
client = anthropic.Anthropic()

response = client.messages.create(
    model="claude-haiku-4-5",
    max_tokens=16000,
    thinking={"type": "enabled", "budget_tokens": 10000},
    messages=[{"role": "user", "content": "Which costs less per liter: 750 ml for $3 or 2 liters for $7?"}],
)
```

The budget must be at least 1,024 tokens and below `max_tokens`. Extended thinking is a legacy feature, so use adaptive thinking on any model that accepts it. Claude Opus 4.6 and Claude Sonnet 4.6 are marked deprecated, and Claude 4.7 and later return a 400 error.